**Dynamic workflows as the recommended setting for teams and large jobs**

Dynamic workflows are the Claude Managed Agents (beta) feature that lets an agent write a program running many agents in phases in the background. They belong on every agent that uses other agents and on any job with many pieces: hundreds of documents to review, many sources to cross-check, or one step repeated across many items. Leave them off if the user has declined workflows or asked to keep cost down. Each agent in a run uses tokens, so the session needs a budget. The feature lives on the `multiagent_20261001` type, which Amazon Bedrock does not accept.